`create_before_destroy` is the lifecycle setting to use when renaming a service account that a federation rule targets in the Anthropic Terraform provider. A rename replaces the account. With this setting, Terraform creates the new account and updates the rule before archiving the old account.

```hcl
lifecycle {
  create_before_destroy = true
}
```

Add that block to the service account first. Next, turn off deletion protection on the account and apply that change alone. Change the name and apply. Finally, set `deletion_protection = true` again and apply.